**Moving a pinned project from `0.x` to v1 of the Anthropic Python SDK**

Marta maintains a script that summarises customer reviews for an online bookshop. It still runs on a `0.x` release of the Anthropic Python SDK, and she wants to step up exactly one major version without landing on version 2 by accident.

The command for the upgrade from `0.x` to v1 carries a version range:

```sh
pip install --upgrade "anthropic>=1,<2"
```

The lower bound `>=1` moves the `anthropic` package off `0.x`, and the upper bound `<2` keeps it on the v1 line. Version 1 needs Python 3.10 or later and contains breaking changes, such as the move of the HTTP layer from `httpx` to `httpx2`. After installing, Marta can run `pyright` or `mypy`, which flag almost all of those changes as errors.